"Did we forget to switch reasoning on?" A reviewer leaves that comment on a Go service that works out paint and primer quantities for a hardware store's customers:

```go
params := anthropic.MessageNewParams{
    Model:     "claude-sonnet-5-6",
    MaxTokens: 16000,
    Messages: []anthropic.MessageParam{
        anthropic.NewUserMessage(anthropic.NewTextBlock("How much paint for these three rooms?")),
    },
}
```

Nothing was forgotten. Thinking, Claude's internal reasoning before its answer, is always on for Claude Sonnet 5.6, Claude Opus 5.6 and Claude Opus 5.5, so a request through the Anthropic Go SDK needs no `Thinking` field for them. Adding the adaptive union, `anthropic.ThinkingConfigParamUnion{OfAdaptive: &adaptive}`, is equivalent to leaving the field unset.

Two other edits would break the call. On these three models, `OfDisabled` returns a 400 at every effort level, and a token budget set with `ThinkingConfigParamOfEnabled` returns a 400 as well.